**Q: Hi! Our workspace on Claude Platform has a setting about human review by Anthropic, and I think someone flipped it. How can I tell whether it was switched on or off?**

Look in the Compliance API activity feed (`GET /v1/compliance/activities`) for `platform_workspace_anthropic_human_review_updated`. That activity is recorded when a workspace's Anthropic human review setting was enabled or disabled, and `workspace_id` says which workspace.

Two optional booleans show the direction. `previous_value` is whether the setting was enabled immediately before the change, and `current_value` is whether it is enabled immediately after. This shortened example shows the setting being turned off:

```json
{
  "type": "platform_workspace_anthropic_human_review_updated",
  "workspace_id": "wrkspc_01HX...",
  "previous_value": true,
  "current_value": false
}
```

Either boolean can be absent or null.